**Why bother running my tools inside my Python app instead of as a separate MCP server?**

*I already have an MCP server running as its own process. What would I gain by changing that in the Claude Agent SDK for Python?*

The Claude Agent SDK for Python lets you define custom tools as in-process SDK MCP servers, which are Python functions served from inside your own application. Compared with external MCP servers, they give you five things. You have no subprocess to manage, since the server lives in your application's process. Performance improves because tool calls skip inter-process communication (IPC) overhead. Deployment shrinks to one Python process rather than several. Debugging gets easier with all the code in a single process. Finally, you get type safety, because tools are direct Python function calls with type hints.